**One link for stakeholders instead of re-sent decks**

Campaign numbers change after a recap goes out, and sending a new deck each time is avoidable. Stakeholders can be given a single link whose contents are refreshed when the data updates. In Claude Cowork, the way to get that link is to ask for a refreshable output in the prompt, with wording such as "create a shared artifact I can refresh from the underlying data."